**Q: My plan cites code from two different repositories. How does html-plan's packer find the files for blocks that point at existing code?**

The `pack.mjs` script in the html-plan plugin (GitHub repository anthropics/claude-plugins-community) fills two things from real files: blocks with a `src=` attribute, and the excerpts behind call rows in `doc-calls` call trees. It reads them from the folder passed with `--root`, or from git when the block has a `ref=` attribute.

`--root` can be given more than once. With several roots, pack looks in each one in the order given, and then beside the page itself. For example:

```
node runtime/pack.mjs plan.html --root <repo> --root <repo>
```

Pass one `--root` for each of your two repositories.